**Memo to finance: forecasting Claude agent spend with prompt caching**

You asked why doubling the length of an agent task more than doubles its cost, and how much prompt caching on the Claude API should offset.

*Why cost curves upward.* By default, every turn sends the system prompt, the tool definitions and all earlier turns again. With turns of equal size, a 15-turn task sends 120 turns' worth of content and a 30-turn task sends 465, nearly four times as much. Cost tracks roughly the square of the turn count.

*What caching changes.* The resending continues, but the repeated start of the request (the prefix) is billed at the cache-read rate instead of the input price. That rate differs by model and is a tenth of the input price or less. Only each turn's new content pays the cache-write rate of 1.25x. The cache lasts 5 minutes by default and agent turns arrive seconds apart, so most tokens on each turn get the discount.

*Reference points.* On DeepResearch Bench II, caching took Claude Fable 5.1 from $40.58 to $5.64 USD per task and Claude Sonnet 5.5 from $5.13 to $1.05 USD. Those runs read 89% to 93% of their input from the cache. At default effort, other workloads without caching cost the following multiples of their cached cost:

- 1.7 times for Claude Haiku 5.5 on short Claude Managed Agents sessions
- 3.1 times for Claude Sonnet 5.5 and 3.3 times for Claude Opus 5.5 on SWE-bench Pro
- 7.3 times for a small Claude Sonnet 5.5 bug-triage agent

Shorter loops re-read less and therefore save less.

*Limits.* These figures are Anthropic-internal and directional, not guarantees. Our forecast should rest on measurements from our own workload.